**Q: Our finance team has a house definition for several metrics. How do we get Claude to calculate them the same way every time it analyzes Databricks data?**

Consider adding Unity Catalog (UC) Functions for those standardized metrics. UC Functions are custom Python or SQL functions that your organization creates in Databricks, and they give Claude consistent calculations. Through the Databricks integration, Claude can run them, so your rules apply uniformly across analyses. Claude Academy's example private equity firm does this with `calculate_normalized_ebitda()`, which applies standard private equity adjustments to reported EBITDA by removing one-time costs and normalizing owner compensation. A custom customer health score is another metric that fits this approach.